# Where a Zoom App Runs: The Eight Running Contexts

A Zoom App is not tied to one place in the Zoom client. The Zoom Apps SDK reference in the partner-built Zoom plugin, part of Anthropic's knowledge-work-plugins repository, explains that an app can load in several surfaces and that each surface has a named running context. An app learns which one it occupies from the `runningContext` property on the object that `config()` returns:

```javascript
const configResponse = await zoomSdk.config({
  capabilities: ['getMeetingContext', 'getUserContext', ...],
  version: '0.16'
});

console.log(configResponse.runningContext);
```

The reference names eight contexts and records which API families each one supports.

| Context | Surface | Meeting APIs | User APIs | Layers APIs |
|---|---|---|---|---|
| `inMeeting` | Meeting sidebar | Yes | Yes | Yes |
| `inMainClient` | Main client panel | No | Yes | No |
| `inWebinar` | Webinar sidebar | Yes | Yes | Yes |
| `inImmersive` | Layers full-screen | Limited | Yes | Yes |
| `inCamera` | Camera mode | Limited | Yes | Camera only |
| `inCollaborate` | Collaborate mode | Yes | Yes | No |
| `inPhone` | Zoom Phone | No | Yes | No |
| `inChat` | Team Chat | No | Yes | No |

User APIs are the one constant, since every context offers them. Meeting APIs split the contexts into three groups: full access in `inMeeting`, `inWebinar` and `inCollaborate`, limited access in `inImmersive` and `inCamera`, and none in `inMainClient`, `inPhone` and `inChat`.

Layers APIs follow a different split. Three contexts, `inMeeting`, `inWebinar` and `inImmersive`, support them, `inCamera` supports them for the camera only, and the remaining four do not support them. The shared state context, `inCollaborate`, shows that the two families are separate, because it has Meeting APIs and lacks Layers APIs. `inPhone`, the phone call app surface, and `inChat`, the Team Chat sidebar, have neither.